**Q: My loop breaks as soon as it sees `session.status_idle`, since idle means the agent is done. Right?**

Not always. A Claude Managed Agents session emits `session.status_idle` any time it is waiting for input. That happens at the end of a turn, and it also happens when a custom tool call needs a response from you, the `requires_action` case. A loop that breaks on every idle event would quit while the agent is waiting for that tool response.

The `stop_reason.type` field tells the two cases apart, and `end_turn` is the exit signal. In Python, inside a loop over `client.beta.sessions.events.stream(session.id)` (beta namespace):

```python
for ev in stream:
    if (ev.type == "session.status_idle" and ev.stop_reason
            and ev.stop_reason.type == "end_turn"):
        break
```

A complete loop also breaks on `session.status_terminated`.